"False alarm, drafts are still generating," writes a developer in the chat channel of a grant-writing tool, ten minutes after Anthropic reported a refused encryption key. Later that hour, drafts stop.

On the Claude API, Messages API requests can succeed for up to 1 hour after a customer-managed encryption key stops working. A passing request therefore means either that the key works or that it failed less than an hour ago. After an `external_key.failed` organization webhook event (beta), a successful test request should be sent again an hour after the event.

Once the key is fixed, the team shouldn't wait for `external_key.recovered`, which might not arrive. It repeats the checks itself: validate the key, then send a Messages API request in each workspace that uses it.

```http
POST /v1/organizations/external_keys/{external_key_id}/validate
```